The data retention requirement of Claude Opus 5.6 is 30 days, with a single stated exception: an organization that is eligible to use Claude Opus 5.6 with zero data retention (ZDR). When the model launched on December 21, 2026, Anthropic asked two groups to check that they meet this requirement. One group was organizations that use ZDR, and the other was organizations that reach Claude through a cloud platform.